**Q: How many skills ship with Claude for Financial Advisors, and what are they called?**

Anthropic's Claude for Financial Advisors plugin for Claude Cowork has eight skills, each a workflow written as plain instructions:

- `/onboarding` for guided first-run setup
- `/pre-meeting` for client review prep documents
- `/post-meeting` for CRM notes and action items after a meeting
- `/compliance` for pre-checking client-facing material
- `/prospect-intake` for normalizing a prospect's statements
- `/portfolio-rebalance-review` for performance, drift and a draft rebalance plan
- `/alts-brief` for a household's alternative investments
- `/estate-and-tax-brief` for estate plan cross-checks and a prior-year tax look-back